`connector_unavailable` is a `400` error code from Approve Connector Request in the beta Connectors API for Claude Enterprise. It is returned when the organization has no Connector for the directory listing and the connector cannot be enabled in claude.ai either. The right response is to deny the Connector Request, so that the members waiting on it receive an answer.